**Q: I assumed a cloud review can only hand me a report, since it doesn't run on my laptop. Do I have to apply ultrareview's findings by hand in Claude Code?**

No. Combine the `ultra` argument with the `--fix` flag:

```text
/code-review ultra --fix
```

This happens in two stages. First, ultrareview, Claude Code's deeper review, runs in the cloud. Then, once the findings arrive back in your session, the command asks Claude to apply them to your working tree. Edits made with `--fix` go through your permission mode, so you may be asked to approve them.

Ultrareview needs claude.ai account authentication, among other requirements. On Amazon Bedrock, Google Cloud's Agent Platform, and Microsoft Foundry it isn't available, and `/code-review ultra` gives you a local review there.